Sending Claude Opus 5.6 a request without a system prompt doesn't mean the model receives no system text. The API supplies a brief addition regardless, and a developer looking for a parameter to disable it won't find one. This text isn't billed, yet it uses part of the context window and counts against a task budget if there is one. The addition is the note that tells Claude Opus 5.6 its approximate writing speed.